**Q: When my chat UI resumes a paused response, the paragraph that was cut off gets printed twice. I assumed the stream picks up at the next character. Should I drop the duplicate deltas?**

Drop them from the screen, but keep them in your data. In Resumable Messages (Claude API beta, header `resumption-2026-10-08`), a resuming request, meaning one that sends the resumption token back, streams the unfinished block over again from its beginning. The repeated output is flagged with `replayed: true`. Your display code should skip whatever the user has already seen. The code that assembles the block should consume every delta, replayed ones included. You never stitch two parts of a block together: once complete, a block holds all of its output from every request.